Before invoices can be analyzed and turned into a dashboard, the records have to reach the conversation as a file. Either a spreadsheet or a CSV file works, as long as it contains the invoice data. There are two ways to hand it over in a chat with Claude: drag the file onto the chat box and drop it there, or click the (+) in the chat bar and browse to it. This upload is the required context for organizing business finances with Claude.